If Security posture attestation events cannot be read from the Activity Feed, check the access requirements in order. First, confirm that Anthropic's Compliance API is enabled. Second, confirm that the credential is a Compliance Access Key covering the organization in question. Third, look at the scopes on that key. Holding both accepted scopes is unnecessary, because either `read:org_audit` or `read:compliance_activities` satisfies the requirement.